Elevator technicians ask a field app questions about a 100K-token service manual, and the app resends the entire manual to Claude Sonnet 5.5 each time. At the $2 per million token input price, that is $0.20 per question before any answer is written.

Prompt caching suits this repeated text. On Claude Sonnet 5.5, storing it costs more than ordinary input: $2.50 per million tokens for a 5-minute cache write, or $4 for a 1-hour cache write. Reading it back costs only $0.10 per million tokens. For this manual, the write comes to $0.25 or $0.40, and each cached read to $0.01.

Length is the limit to watch. The minimum cacheable prompt on Claude Sonnet 5.5 is 512 tokens. The manual clears that easily, but the app's separate 200-token parts-lookup prompt is too short to cache.